**Isn't each agent in a Managed Agents roster limited to a single thread per session?**

No. In a Claude Managed Agents multiagent session (beta), one rostered agent can be spawned many times. Each spawn is a thread, meaning a context-isolated event stream with its own conversation history. That is how a lead gets independent review passes on a code change: it lists one read-only reviewer agent in its roster and sends the same review brief to several threads of that reviewer. Creating "Reviewer A" and "Reviewer B" as duplicate agents is unnecessary. The reviewer's `description` can advertise the option, for example "Spawn several on the same change for independent reviews." After the reports come back, the lead de-duplicates the findings and checks each one against the code.